**What's a beta header, and which ones do I need for dreams in Claude Managed Agents?**

A beta header lets you use experimental features and new model capabilities before they become part of the standard API. Dreams, which are asynchronous jobs that turn a memory store and past sessions into a reorganized memory store, are in research preview on the Claude API and have two required beta headers:

- `managed-agents-2026-04-01`
- `dreaming-2026-04-21`

The second is the one that dream endpoints themselves demand, while session calls use the first. Copy the values exactly, dates included. When you work through the Claude SDK, it sets the right header on each call.